# An engineer's journal: rolling out CMEK on Claude Platform on AWS

**Monday.** We want customer-managed encryption keys (CMEK) for the new summarization service. Our key will sit in AWS KMS and wrap the data keys that Anthropic encrypts stored data with. My first plan was to reuse the workspace that the prototype has been calling for weeks.

**Tuesday.** I dropped that plan. On Claude Platform and Claude Platform on AWS, a workspace that is already in use can need up to a day before an attached key takes effect. Data written in the meantime would stay under Anthropic's key, and the prototype writes all day. Anthropic recommends a new workspace for this reason: when the key is attached before a workspace's first request, it takes effect with that request. I created a fresh workspace and asked the team to send nothing to it yet.

**Wednesday.** While drafting the key policy, I wanted it to name our workspace, and I pasted in the identifier beginning with `wrkspc_`. A teammate caught it. That string is the workspace ID. An AWS KMS key policy names a workspace by its compartment ID, which is a UUID Anthropic assigns to each workspace for encryption. I swapped in the UUID.

**Thursday.** The order today was key first, traffic second. I attached the key to the untouched workspace and only then pointed the service at it, so the key took effect on the first request.

**Friday.** AWS CloudTrail shows operations on the key, with a few error entries among them. Some CloudTrail errors are expected under CMEK, so I am sorting the entries into expected and unexplained before writing any alert rule.